Claude Opus 5, Claude Sonnet 5 and Claude Fable 5 carry the same version number but do not all have the same knowledge cutoff, the date up to which training data extends. Opus 5 was trained on data up until May 2026, while Sonnet 5 and Fable 5 were trained on data up until January 2026. Each may be unaware of events after its own cutoff.